Claude Platform on AWS identifies models by their bare first-party strings. A request names `claude-sonnet-5-6` or `claude-opus-5-6` with nothing in front, the same values used on the first-party Claude API. The `anthropic.` provider prefix belongs to Amazon Bedrock model IDs and should not be added here.

```python
model="claude-sonnet-5-6"
```